**Do project tags use up the five `group_by` slots?**

*The Usage and Cost Analytics API caps grouping at five dimensions. I assumed each project tag takes a slot, same as the project ID. True?*

No. The API's limit is five dimensions in `group_by` (`group_by[]` in cURL), but in the project reporting beta (header `analytics-usage-cost-2026-08-24`), only `claude_project_id` counts toward it. Project tags don't. These entries use two of the five, `claude_project_id` and `model`:

```
group_by[]=claude_project_id
group_by[]=model
group_by[]=tags.claude_project[cost_code]
```

Project tags have a separate allowance. It's up to 5 when `time_bucket_width` is `1d` or unset. It's 1 for `1h` or `1m`, widths that are supported only when there's no other dimension such as `model`.